**Retention of prior thinking blocks is model-specific**

Retention of earlier thinking blocks, meaning which reasoning blocks from previous assistant turns a model keeps in a conversation, is a per-model property on the Claude API. A rule observed on one Claude model therefore can't be assumed for another. What the application sends is governed separately: each assistant turn goes back exactly as it came, `redacted_thinking` blocks too. A thinking block that was edited, reordered or dropped from a run of blocks causes a 400 `invalid_request_error`, whichever assistant turn it is in.